**Two of three servers restarted is not finished**

With one server still waiting on its restart, a held token works again as soon as someone puts the MCP server entry back on the agent. Only when every self-hosted Claude Managed Agents server has restarted is that gap closed. One job remains afterward: if vaults hold other credentials for the same MCP server, revoke each one at the place that issued it. Together these two actions finish the procedure for stopping access under a workload authorization grant, the beta mechanism that trades a signed JWT for an agent's OAuth token.